Imagine a developer uploads a slide deck PDF for Claude with a two-hour lifetime, then learns that the review will run all afternoon. The existing file's end time can't be pushed back, and any message that references it after those two hours fails. The cause is the Files API expiry rule: whatever `expires_in_seconds` was given at upload stays in force for that file.